A retailer is adding automated tests to a twenty-year-old inventory system. The agent hands modules to subagents and runs tools repeatedly, but it gets cut off mid-job. Its output limit is still 4096, copied from a simple chat example, even though the developer raised effort to `xhigh`.

Effort (`output_config.effort`) sets how many tokens Claude spends, and `max_tokens` caps the output. When Claude Opus 5 or Claude Opus 4.8 runs at `xhigh` or `max`, `max_tokens` should be large, so the model has room to think and act across subagents and tool calls. A reasonable default is to start at 64k tokens and tune from there. The relevant Messages API fields look like this:

```json
{
  "model": "claude-opus-4-8",
  "max_tokens": 64000,
  "messages": [{"role": "user", "content": "Write tests for the reorder module"}],
  "output_config": {"effort": "xhigh"}
}
```

For Claude Opus 5, the model ID is `claude-opus-5`.